**MCP Inspector threat model: what does it cover?**

Five areas: the web backend's token, Docker, secret storage, stdio servers, and the daemon of `mcpdo`, the experimental client that keeps a server connection open across commands. Two of these appear early in normal use. The web client prints a URL carrying a per-launch API token. For secret storage, the Inspector keeps OAuth tokens, OAuth client secrets, and stdio `env:` values in the OS keychain when one is available. Without a keychain (Linux lacking libsecret or a Secret Service, headless and SSH sessions, Termux, and containers with a mounted volume), it writes them to `~/.mcp-inspector/secrets.json`, unencrypted unless you supply a key.